**Compliance permissions on Claude Models on Google Cloud (Anthropic managed)**

Five compliance IAM permissions authorize the Safety Cases API on Claude Models on Google Cloud (Anthropic managed), and their reach is every workspace in the organization:

```
complianceReviewCases.get     GET /v1/compliance/review/cases/{id}
complianceReviewCases.list    GET /v1/compliance/review/cases
complianceReviewCases.update  POST /v1/compliance/review/cases/{id}/respond
complianceReviewNotices.list  GET /v1/compliance/review/notices
complianceReviewItems.get     GET /v1/compliance/review/items/{id}
```

`roles/claude.admin` includes them. The other two predefined roles, `roles/claude.user` and `roles/claude.viewer`, do not.